**`app.ontoolinputpartial` and `app.ontoolcancelled`**

`app.ontoolinputpartial` and `app.ontoolcancelled` are two handlers on the `@modelcontextprotocol/ext-apps` `App` used by MCP app widgets. The first fires while Claude is still streaming a tool's arguments, and Anthropic's `build-mcp-app` skill suggests using it to show a skeleton, a placeholder such as "Preparing: <title>…", before the result lands. The second fires if the call is aborted, which is the moment to clear that skeleton.

```js
app.ontoolinputpartial = ({ arguments }) => {...}
app.ontoolcancelled = () => {...}
```